Signing is tomorrow, and a paralegal notices that the final list of the target's major contracts still has margin notes from the legal team, such as reminders about borderline items. She asks whether the notes are protected if they go out with the agreement.

According to the material-contract-schedule skill in anthropics/claude-for-legal, the document's status changes at delivery. A material contracts disclosure schedule, once delivered as an exhibit to the executed purchase agreement, is a deal document and is not privileged. A working draft is different: the skill treats it as inheriting privilege from the diligence materials it came from. Notes left in place would therefore travel inside a document that the skill describes as unprivileged. Its instruction is direct: "strip any internal annotations before delivery." The paralegal should remove every internal note so that the delivered exhibit contains only the schedule.